Tonight's Terraform run at a flower-delivery network will update Claude's instructions in the florists' Slack channels. An hour before it, the developer learns that an owner has just restricted Claude's settings in claude.ai, and she considers asking for the restriction to be lifted so the run can write.

That isn't needed. The owner enabled **API / Terraform read-only mode**, the label for Claude Tag read-only mode, found on the **Advanced** tab of Claude Tag's **Slack** page. Despite that label, the mode limits people, not the API or Terraform. It makes claude.ai and Slack refuse most manual changes to Claude Tag, while every Claude Tag API endpoint responds the same way whether the mode is on or off.

She leaves the mode on and runs Terraform unchanged. The Claude Tag API is a beta available only to Claude Enterprise organizations.